Two nearly identical agents coach users of a lock-sport hobby forum. When a safety classifier declines a question, one of them often still produces an answer and the other doesn't. The Java developer finds a single difference: the second agent names the region where its model calls run.

That difference explains it. On self-hosted Claude Managed Agents with the `anthropic` provider (the Claude API), the server requests server-side model fallback by default, so another Claude model, chosen by Anthropic, can answer a declined request. Agents that pin an inference region are the exception to that default.

The pinning field is `inference_geo`, written `inferenceGeo` in Java and PHP and `InferenceGeo` in C# and Go. Leaving it unset keeps an agent under the default fallback. The fallback model might be less capable than the agent's own, and no event reports when it steps in.